# Claude Mythos 5.2 and the move from Claude Mythos 5

Claude Mythos 5.2 (`claude-mythos-5-2`) is the counterpart to Claude Fable 5.2, with the same capabilities. It is available only to organizations verified through Anthropic's verification programs, of which the Cyber Verification Program is one. A team on `claude-mythos-5` should confirm that its organization can use Claude Mythos 5.2 before it changes any model ID.

Four breaking changes in the Messages API carry over unaltered from the Claude Fable 5 to Claude Fable 5.2 migration. First, forced tool choice, meaning a `tool_choice` of type `any` or `tool`, returns a 400 error. Second, editing earlier turns invalidates thinking blocks, the `thinking` content that carries the model's reasoning from turn to turn. Third, the `computer_toolset_20260801` toolset takes the place of `computer_20251124`, which fails with a 400 error on every platform except Amazon Bedrock. Fourth, under the beta advisor tool, a Claude Mythos 5.2 executor (the model running the request) needs Claude Mythos 5.2 or Claude Fable 5.2 as its advisor.

Thinking blocks are compatible in one direction only. Claude Mythos 5.2 can read what Claude Mythos 5 produced, so a conversation upgraded midway retains its earlier reasoning. Going backward, Claude Mythos 5 cannot read the newer model's blocks. That case isn't an error: the API removes the blocks and the request succeeds.

Prices are lower on the newer model. Per million tokens, input falls from $10 USD on Claude Mythos 5 to $8 USD on Claude Mythos 5.2, and output from $50 USD to $40 USD. Prompt cache reads drop from $1 USD to $0.20 USD per million tokens.